Dmitri is moving his accounting jobs from an older scheduler to Claude Managed Agents. His old setup used a shortcut word for "once a day" and a special letter in one pattern, and he asks whether the same strings will describe his agents' schedules.

They will not. In the Anthropic Terraform provider (public beta), the `anthropic_beta_deployment` data source shows a deployment's schedule in `schedule.cron.expression`, where a deployment is a configured instance of an agent. That expression is plain 5-field POSIX cron. Extended cron syntax is not supported: no seconds field, no year field, and none of the special characters L, W, # and ?. Predefined shortcuts such as @daily are not supported either. Dmitri has to restate each job in five fields (minute, hour, day-of-month, month, day-of-week), in the style of "0 9 * * 1-5" for weekdays at 9am.